Two terminal tabs are open on a veterinary-records engineer's screen: one in the folder for the fresh link between Claude and the appointment system, one in the folder for the retired link. It's time to shut the retired one down, and the most recent shell history is full of the new install's name.

This is the risky moment when replacing an MCP tunnel marked "This is a beta tunnel" in Claude Enterprise. A removal command that names `mcp-tunnel-3`, or that runs in its directory, acts on the new install and would take down the replacement. The engineer uses the old install's own name instead, which is `mcp-tunnel` by default, and works from the old directory. If the old tunnel runs in more than one place, the stop procedure is repeated for each install.